**A read-only scope in the credential is not a limit**

To keep a newsroom's fact-checking agent from editing articles, a developer chose a read-only scope for its credential and considered the job done. The agent runs on self-hosted Claude Managed Agents and gets its OAuth token through workload authorization grants (beta), in which the server trades a signed agent token for access to an MCP server.

That choice isn't a boundary. By default, any caller with a role on the self-hosted server can create agents and vaults, and so pick the scope. The authorization server is what sets the limits, so the restriction belongs in its rules. Write those rules for the specific agent, because a rule wider than one agent admits other agents. Also review who can start or message the agent's sessions, since each of those people uses the agent's access.